`BetaMessageBatchErroredResult` represents a request in a Claude API Message Batch whose processing failed. Its `type` is `"errored"`, and its `error` field is a `BetaErrorResponse`. That response has three fields of its own: `type`, set to `"error"`; a nested `error` object of type `BetaErrorObject`; and `request_id`, which is a string or null. On a line of the results file, the innermost error object is therefore located at `result.error.error`.